An access-review tool at a manufacturing company needs a full roster of Claude users, covering staff who chat and engineers who run API workloads. Its developer planned one loop per organization and expected to gather stored content from each in the same way.

The Compliance API treats the two needs differently. A Claude Enterprise tenant has a parent organization with linked claude.ai organizations (chat and content) and Claude Console organizations (Claude API workloads). For a key that covers the parent organization, the directory endpoints, meaning organizations, users, roles, and groups, return data from every linked organization of either kind. That key supplies her whole roster.

The content endpoints are narrower. Chats, files, projects, project attachments, and sessions serve Claude Enterprise data only, and the chat, file, and project endpoints return claude.ai chats, files, and projects. Both endpoint groups require a Compliance Access Key carrying the relevant scope.